A token issued under one parent organization, or by another endpoint, cannot be used to page through local sessions (those run on users' machines) or their messages in the Claude Platform Compliance API. Neither can a token that was shortened or changed after being saved. Recovery means taking the previous response's `next_page` exactly as returned and sending it to the issuing endpoint and session. Each of these cases surfaces as HTTP 400, type `invalid_request_error`, with the message `The page parameter is not a valid cursor for this request.`